**`ant beta:worker` and SDK workers with a self-hosted server**

The `ant beta:worker` commands and SDK workers run an agent's tools for a self-hosted Claude Managed Agents server in the same way that they do for self-hosted sandboxes. One deployment style is excluded: workers triggered by webhooks, since a self-hosted server sends no webhooks. Running your own workers is optional. The quickstart stack creates an environment and runs its workers, and the Helm charts for Kubernetes do the same.